How an AI application uses its LLMs, and how it manages the context that it has been given, are matters that the protocol leaves to the application. A developer looking for rules on either topic will not find them in the Model Context Protocol (MCP), because MCP limits itself to one subject: the protocol by which context is exchanged between clients and servers.